# Troubleshooting: an MCP server rejects a valid sampling result

These entries apply to Model Context Protocol (MCP) servers that send `sampling/createMessage` and parse the client's `CreateMessageResult` under schema version 2026-07-28. The type is deprecated as of that version (SEP-2577) and remains specified for at least twelve months.

**Symptom: reading `content.text` works for simple questions and fails once tools are offered.**

The parser assumes that `content` is one object. The field, which `CreateMessageResult` inherits from `SamplingMessage` along with `role` and `_meta`, holds either a single `SamplingMessageContentBlock` or an array of them. A response that calls two tools arrives as an array:

```json
{
  "role": "assistant",
  "content": [
    {"type": "tool_use", "id": "call_abc123", "name": "get_weather", "input": {"city": "Paris"}},
    {"type": "tool_use", "id": "call_def456", "name": "get_weather", "input": {"city": "London"}}
  ],
  "model": "claude-3-sonnet-20240307",
  "stopReason": "toolUse"
}
```

Normalize the field first, for example in TypeScript, and then branch on each block's `type`:

```ts
const blocks = Array.isArray(result.content) ? result.content : [result.content];
```

**Symptom: validation fails on an unfamiliar `stopReason`.**

The validator treats the field as a closed enum, but it is an open string so that provider-specific reasons can pass through. Only four values are standard:

| Value | Why sampling stopped |
|---|---|
| `"endTurn"` | The assistant's turn ended naturally. |
| `"stopSequence"` | A stop sequence was encountered. |
| `"maxTokens"` | The maximum token limit was reached. |
| `"toolUse"` | The model wants to use one or more tools. |

Accept any string and add a default branch for values outside this table.

**Symptom: `stopReason` is missing.**

This is legal. The field is optional and reports the reason only if it is known, so the server needs a path for its absence.